**The command router in `handleBotNotification`**

The simple command router in the Zoom plugin's Team Chat chatbot example (anthropics/knowledge-work-plugins) tests `cmd`, the text a user sent, with `cmd.toLowerCase().includes(...)`, so matching ignores case. It knows three sample commands. `help` lists the commands, `ping` replies "Pong! 🏓", and `demo` sends buttons through `sendMessageWithButtons`. Other text is echoed back with a suggestion to type "help".

```javascript
if (cmd.toLowerCase().includes('help')) {
  await sendTextMessage(toJid, accountId,
    'Available commands:\n- help: Show this message\n- ping: Test bot\n- demo: Show demo buttons'
  );
}
else if (cmd.toLowerCase().includes('ping')) {
  await sendTextMessage(toJid, accountId, 'Pong! 🏓');
}
```